# Decision guide: choosing a technique against Claude hallucinations

Hallucinations are outputs that are false or that don't match the context given to the model. The basic toolkit for Claude has three parts: letting it say "I don't know," grounding answers in direct quotes, and verifying claims through citations. Advanced techniques add further ways to inspect results. The situations below show where several of these fit.

**The input may not contain the answer.** State outright that Claude may admit uncertainty, a step that can drastically reduce false information. For an M&A report, the prompt can direct Claude to say "I don't have enough information to confidently assess this" whenever it is unsure or the report lacks what is needed.

**A reviewer must be able to trace each statement.** Require a quote and a source for every claim, so that the response can be audited line by line.

**Unsupported statements should never reach the final text.** Have Claude go back over its response once it is written, hunting for a supporting quote for each claim and withdrawing those that have none. In a press release drafted solely from supplied documents, Claude can flag each deletion with empty [] brackets.

**One particular answer looks wrong and you want to know why.** Choose chain-of-thought verification. With thinking set to `display: "summarized"`, the `thinking` blocks carry summarized reasoning, and reading it can uncover faulty logic or assumptions.

**You want a signal that comes from comparing outputs.** Best-of-N verification runs Claude on a single prompt multiple times. Places where the results diverge could be hallucinations and deserve a closer look.